During debugging, you notice that an agent's model received an error from a tool that normally works. The agent runs on self-hosted Claude Managed Agents, and the tool comes from a Model Context Protocol (MCP) server, which connects agents to another system. Response size is worth ruling out. If this particular call returned more than 8 MiB, the self-hosted server refused the response under its MCP size limit and gave the model an error instead of the result.